**Does "limited" networking on a Managed Agents cloud environment rule out package managers and MCP servers entirely?**

No. A Claude Managed Agents environment with `'type' => 'cloud'` can set its `networking` block to `'type' => 'limited'` and add two boolean flags next to it: `allow_package_managers` and `allow_mcp_servers` (MCP is the Model Context Protocol). This PHP SDK call keeps networking limited and turns both flags on:

```php
$environment = $client->beta->environments->create(
    name: 'build-env',
    config: [
        'type' => 'cloud',
        'networking' => [
            'type' => 'limited',
            'allow_package_managers' => true,
            'allow_mcp_servers' => true,
        ],
    ],
);
```

Note that there are two `type` keys. The outer one sets the kind of environment, and the inner one sets the networking mode; the flags sit inside `networking`.